**Turn off artifact sharing while you still can**

Ben, a recruiter, once shared a draft interview rubric, built as a Claude artifact, with anyone who has the link. The rubric is out of date. He figures that moving his personal Claude account into his company's organization will kill the link for him.

He shouldn't count on it. When a personal account migrates to a Team or Enterprise organization, public links to artifacts shared with anyone who has the link usually stop working, but some shared links may keep working. Once the personal account closes, he can't change the sharing setting.

The reliable step is to turn off sharing, in the personal account and before the move, on any artifact he doesn't want left shared. The rubric itself can still move to his organization account as a private copy, even if its public link stops working.